You want an agent to reach only your package mirror from bash and only one documentation site through web fetching. In a self-hosted Claude Managed Agents environment these goals are configured separately. Traffic from bash leaves your container, which has no default restriction, so you write the firewall or VPC rule yourself. Fetching is server-side, so it is limited in the agent toolset with `allowed_domains` or `blocked_domains`, or switched off through `enabled`. The organization's web settings, on the Capabilities page of the Console, also apply. The two tools controlled this second way are `web_fetch` and `web_search`.